**Decision guide: what a monitor checks, and how much of it**

These choices come from the guidance for protocol Section 10.7, Clinical Monitoring, in the clinical-trial-protocol skill of Anthropic's anthropics/healthcare repository. The skill's drafts are preliminary and require professional consultation.

**Should monitoring be on-site or central?** The plan may use on-site monitoring, central monitoring, or both. Central monitoring means remote review of electronic case report form (eCRF) data in real time. It focuses on key data points and uses statistical methods to find outliers, unusual patterns and potential fraud.

**How intense should it be?** Intensity is set by risk level, following the FDA guidance titled "Oversight of Clinical Investigations — A Risk-Based Approach to Monitoring".

**Which data needs full verification?** Source data verification (SDV) is the monitor's comparison of eCRF data with source documents, meaning the original records. Four kinds of key data point receive 100% SDV: the primary endpoint, serious adverse events (SAEs), eligibility and informed consent. Other data points receive targeted SDV on a sample of participants.

**What else is checked on a sample?** Signed consents are verified, and eligibility under the inclusion and exclusion criteria is confirmed, for a sample of participants.

**Which other activities belong in the plan?** The monitor reviews regulatory documents: institutional review board (IRB) approval, informed consent forms, the principal investigator's CV, training documentation and the delegation log. The monitor also confirms that SAEs reached the sponsor and IRB within required timeframes, verifies drug or device accountability records, identifies protocol deviations, and reviews data completeness and quality.

**Where do findings go?** After every visit the monitor writes a report for the sponsor. The site receives the findings and responds to issues, with follow-up on corrective actions.